An accountant seconded to a deal team traces the tax line in a buyout workbook and finds it pulling cells from the borrowing schedule. She also sees a projected loss in the first year and is unsure what the tax row should do with it.

Anthropic's lbo-model skill, in the model-builder plugin of the financial-services repository, names tax calculations as a pattern that frequently causes issues in LBO (Leveraged Buyout) models. Its rule is that tax formulas should reference only the relevant income line and the tax rate. They should not reference unrelated sections, and debt schedules are its example, so the links she found would fall outside the rule.

For the loss year, the skill doesn't prescribe one treatment. It says to consider whether losses create tax shields or are simply ignored, which leaves a choice to be made for each model.